**`batches().results` in the Anthropic Rust SDK**

`client.messages().batches().results` reads the results of a message batch. It takes `BatchResultsParams`, calls `GET /v1/messages/batches/{message_batch_id}/results`, and returns a `JsonlStream<MessageBatchIndividualResponse>` when awaited. The return value in the Anthropic Rust SDK is therefore a stream whose items are `MessageBatchIndividualResponse` values, not a `MessageBatch` and not a `Page`.

```rust
// params: BatchResultsParams
client.messages().batches().results(params).await
// JsonlStream<MessageBatchIndividualResponse>
```